The agent said something, the agent used a tool, the session went idle, hit an error or terminated: these five happenings are what the Go streaming pattern for Claude Managed Agents reacts to. A switch on `current.AsAny().(type)` separates them, `current` being the streamed event. In the `anthropic` package of the Anthropic Go SDK (beta namespace), the two agent-side types are `BetaManagedAgentsAgentMessageEvent` and `BetaManagedAgentsAgentToolUseEvent`. The three session-side types are `BetaManagedAgentsSessionStatusIdleEvent`, `BetaManagedAgentsSessionErrorEvent` and `BetaManagedAgentsSessionStatusTerminatedEvent`.

```go
switch current.AsAny().(type) {
case anthropic.BetaManagedAgentsAgentMessageEvent:
case anthropic.BetaManagedAgentsAgentToolUseEvent:
case anthropic.BetaManagedAgentsSessionStatusIdleEvent:
case anthropic.BetaManagedAgentsSessionErrorEvent:
case anthropic.BetaManagedAgentsSessionStatusTerminatedEvent:
}
```